**Am I right that dispositions in the Zoom Contact Center API follow the usual list, create, get, update, delete pattern?**

Yes. GET on `/contact_center/dispositions` lists dispositions (`listDispositions`) and POST on the same path creates one (`createDisposition`). For a single disposition, use `/contact_center/dispositions/{dispositionId}`, where GET retrieves it (`getDisposition`), PATCH updates it (`updateDisposition`) and DELETE deletes it (`deleteDisposition`).

Those five make up half of the Dispositions tag, which has 10 operations in the Contact Center endpoint inventory of the partner-built Zoom plugin for Claude. The other five handle disposition sets, under `/contact_center/dispositions/sets`. All paths are relative to the base URL `https://api.zoom.us/v2`.